`ANTHROPIC_WORK_SECRET_FILE` gives the path of a file that contains the work item's secret, the credential that a self-hosted Claude Managed Agents server accepts for one session only. Production workers for such a server use it where the spawn-script setup for self-hosted sandboxes sets `ANTHROPIC_WORK_SECRET`. The file must be readable by the container's user alone. One way to create it is to pipe the secret to the container's standard input and let the container write the file before the worker starts.